Lena in support opened a Slack thread and asked Claude to summarize a bug. Then Omar from engineering asked it for a fix, and a product manager asked for release wording. Lena's manager worries that her team will be charged internally for all of it.

Claude Tag, which is Claude working in Slack, attributes channel spend to at most one Slack user at a time, and requested work goes to whoever requested it. The spend for each reply is assigned to the member whose message Claude was answering. So the summary counts toward Lena, the fix toward Omar, and the release wording toward the product manager. The thread's cost is split among them.

These figures appear when the beta cost endpoint of the Usage and Cost Analytics API, available on Claude Enterprise plans, is grouped by `claude_tag_user_id`.